One schema per department and role-level security are the two controls Cyera places on the Snowflake data it has connected to Claude, according to Steve Klementowski, Cyera's VP of AI. Giving each department its own schema, or grouping of tables, lets the company decide which tables that department receives. Role-level security limits what an individual can view, so that people can't see data from outside their region.